**Q: I raised `CLAUDE_CODE_OTEL_CONTENT_MAX_LENGTH` to 262144, but Claude Code still truncates content far earlier. Is the variable being ignored?**

Look for a lower OpenTelemetry SDK attribute limit. `CLAUDE_CODE_OTEL_CONTENT_MAX_LENGTH` is Claude Code's maximum length for attributes such as model responses and tool content. When `OTEL_ATTRIBUTE_VALUE_LENGTH_LIMIT`, or one of its logrecord and span variants, is set below it, Claude Code truncates at the smaller value. It does this so the `[TRUNCATED ...]` marker stays within the SDK limit.

```bash
export CLAUDE_CODE_OTEL_CONTENT_MAX_LENGTH=262144
export OTEL_ATTRIBUTE_VALUE_LENGTH_LIMIT=32768
```

With these two values, truncation happens at 32768. To get longer content, raise the SDK limit too, provided your backend accepts larger values.